**Q: I've run listing experiments before. Am I right that the AppScreens plugin's A/B testing skill picks a single change to test, and that creating the Apple test depends on a connection?**

Right on both counts. The skill is screenshot-ab-test, part of the AppScreens plugin in the Claude marketplace. It plans and sets up A/B tests and campaign pages for app store screenshots. Its approach is to choose the one change to test and then build the variant, the alternative version that carries that change. With AppScreens connected, it can go further and create an Apple product page optimization test. The connection is the stated condition for that step.